**Q: Saw `between_tools` as a thinking type in a Claude request. What does it do, and will Claude Sonnet 5.5 take it?**

The setting turns off up-front thinking:

```json
{"thinking": {"type": "between_tools"}}
```

Claude Sonnet 5.5 accepts it: the Models API reports `thinking.types.between_tools.supported` as `true` for that model, while `thinking.types.disabled.supported` is `false`. For any other model, read the same `between_tools` flag in its `capabilities` object. When the value is `false`, the model rejects `"between_tools"` with a 400 error.

Acceptance of the setting doesn't cover every combination of parameters. A model reporting `true` can still turn the request down for another reason, such as an effort level it doesn't allow together with `"between_tools"`.